A researcher already has one sandbox manager running on his Docker engine for an ongoing experiment. He wants to try a second project that brings its own, and he worries that he must shut the first down or that the two will collide.

The containerized gateway in Anthropic's openshell-policy quickstart can run beside another NVIDIA OpenShell gateway on the same Docker engine. Three things keep them apart: it uses its own ports, its own compose project, and its own sandbox label.

He can therefore leave the existing gateway running and start the quickstart's one the normal way, after `make dev`, `make ops-image` and `make pki`:

```sh
make gateway-up
```

That starts this gateway on `127.0.0.1:18670` and registers it for the OpenShell CLI.